An author deciding what to write inside a Claude Code plugin skill can check the draft against five points. The text should say what the skill helps with, define the conditions that activate it, organize its information logically, give concrete steps, and add practical examples where those are helpful. These points are labeled clear purpose, when to use, structured guidance, actionable instructions and examples in the Skill Content Guidelines of `example-skill`, the reference template in anthropics/claude-plugins-official.